**Claude can't write an ordinary `.json` file**

Claude may fail to write a `.json` file that has nothing to do with Claude Code's configuration, with an error saying that writes to Claude Code settings files are blocked. This can happen when two things hold at once. First, `permissions.blockWritesOutsideWorkingDirectories` is on, which protects settings files from Claude's writes. Second, Claude Code is unable to resolve its managed settings folder, and in that state it regards any `.json` file as a settings file. The remedy lies with your administrator, who needs to check the `managed-settings.d/` folder.